**Background commands started by background subagents**

A background subagent in Claude Code, one that runs concurrently while you continue working, can start a background Bash or PowerShell command and leave it running past the end of its turn. The command doesn't have to finish before the turn does. When the command ends, Claude Code sends a notification to that subagent.